**Q: I've got two agents, and my TypeScript Agent SDK code passes one's output to the other. I've been tagging those messages with `origin: { kind: "peer" }` since they come from another agent. Is that the right use?**

A: No. In `SDKMessageOrigin`, `peer` marks a message from another Claude Code agent: an in-process teammate or subagent, or a cross-session peer, meaning another of your Claude Code sessions. The desktop app, which relays such messages between your sessions, declares this kind. It isn't one your application should set, and if you do, Claude reads the message as the user's by default. To relay another agent's output from your own code, send it as its own message with `isSynthetic` and `client_composed` both set to `true`, and leave `origin` unset.